A platform administrator reviews every integration before colleagues may add it, and her checklist starts with a simple item: exactly which tools does it give Claude, and what are they called?

For the Origin plugin in the Claude marketplace, the answer is short. Its listing shows two tools:

```
analytics_describe_schema
analytics_query
```

Both names begin with "analytics", matching Origin Analytics, which the listing says connects Claude to live endpoint telemetry through a typed analytics graph spanning endpoints, identities, sessions, prompts, and files. The administrator can record `analytics_describe_schema` and `analytics_query` as the complete tool list that Origin's page presents. Her colleagues, according to the same page, would ask their questions about AI agents on the organization's devices in plain English from within Claude.